**Troubleshooting: a Managed Agents session is stuck at `requires_action`**

*Symptom.* A Claude Managed Agents (beta) session that uses a self-hosted sandbox stops progressing after an `agent.custom_tool_use` event, and its stop reason is `requires_action`.

*Meaning.* The agent called a custom tool, a tool your own code is responsible for running, and it is waiting for the matching `user.custom_tool_result`. The tool is declared on the agent, but no worker or client is serving it. Workers answer only the tools registered with them, and the session remains paused until something posts the result.

*Check that both steps were done.* A `custom` entry in the agent's `tools` is half of the setup. The implementation must also be registered with the worker.

*Check the names.* The declared `name` has to match the tool the worker registers. A declaration for `get_order_status` is not served by a tool registered as `order_status`.

*Check the worker type.* An `ant` CLI worker cannot register custom tool implementations at all. Switch to the SDK worker, `EnvironmentWorker`, which is available in the Python, TypeScript and Go SDKs, and include the tool in its `tools` factory (`ToolsFunc` in Go) along with the built-in toolset.

*Check where the worker runs.* For the sandbox-per-session pattern, run the SDK worker inside the sandbox.

*To resume the paused session,* have a worker or client post the `user.custom_tool_result` that matches the outstanding call.